`BetaTelemetryDestination` is the object returned by the Claude API's beta Retrieve a Telemetry Destination endpoint (`GET /v1/organizations/telemetry_destinations/{destination_id}`). It represents an OpenTelemetry destination and describes four things: the OTLP/HTTP endpoint, the request headers that accompany every delivery to that endpoint, the content of the exported spans, and the workspaces that the destination covers.